Workloads that run in Azure Kubernetes Service (AKS) pods reach the Claude API through Microsoft Entra by linking a Kubernetes service account to a user-assigned managed identity. Kubernetes places a service account token in the pod, at the location given by `AZURE_FEDERATED_TOKEN_FILE`. The cluster's own OIDC issuer signs that token, so it is not an Entra-issued token. This Workload Identity Federation path for AKS is called Entra Workload Identity. VMs, VM Scale Sets, App Service, Functions and Container Apps use a managed identity instead.